Priya directs a veterinary clinic group that has just opened two more locations. She needs to work out how many people to add and how to arrange them, and before relying on Claude she wants to read the instructions it would follow.

Those instructions are the org-planning skill, part of the human-resources plugin in the GitHub repository anthropics/knowledge-work-plugins. In that plugin, a skill is domain knowledge that Claude uses automatically when it is relevant. The org-planning skill covers headcount planning, org design and team structure optimization, which matches both halves of her problem.

To read it, she opens the file human-resources/skills/org-planning/SKILL.md in the repository. It states its purpose in one line: "Help plan organizational structure, headcount, and team design." The file then lists planning dimensions, healthy org benchmarks and the outputs to produce.